`zoom-video-sdk-linux_x86_64.tar.xz` is the Zoom Video SDK archive that the Linux session-join example unpacks as its first build step. That example, titled "Session Join Pattern", belongs to the partner-built Zoom plugin in Anthropic's knowledge-work-plugins repository on GitHub. It extracts the archive with `tar -xf` and then changes into the directory named `zoom-video-sdk-linux_x86_64`, where the later steps of copying Qt5 libraries and building with CMake take place.

```bash
tar -xf zoom-video-sdk-linux_x86_64.tar.xz
cd zoom-video-sdk-linux_x86_64
```